The "Description Quality" group in the validation checklist of plugin-dev's skill-development skill sets four requirements for the frontmatter description of a Claude Code plugin skill. It should be written in third person, in the form "This skill should be used when...". It should include specific trigger phrases that users would say. It should list concrete scenarios such as "create X" or "configure Y". And it should not be vague or generic.